**Extended thinking is incompatible with forced tool use**

Extended thinking, the Claude API mode that uses `thinking.type` of `"enabled"` and `budget_tokens`, returns an error when a request also forces tool use, meaning that it requires the model to call a tool. Adaptive thinking (`"adaptive"`) has no single rule for this combination. Whether forced tool use works there depends on the model, so migrating does not guarantee that the combination becomes available.